# Configuration review: a write-enabled Microsoft 365 entry

An administrator submits a `managedMcpServers` entry for Claude Desktop's local Microsoft 365 connector. Its `scope` field lists four scopes: `Mail.Send`, `Calendars.ReadWrite`, `Sites.ReadWrite.All`, and `Notes.ReadWrite`. The stated goals are forwarding mail, setting automatic replies, editing files, and updating a team's OneNote notebook.

**Forwarding is missing a scope.** `Mail.Send` enables sending mail, sending drafts, and forwarding, but the latter two need `Mail.Read`, `Mail.ReadWrite`, or `Mail.Read.Shared` for pre-send checks. The standard read set includes one, yet an explicit list replaces that set, so add it back.

**Automatic replies need another scope.** `Calendars.ReadWrite` handles creating, updating, deleting, and responding to events. Automatic replies, mail filters, and category management belong to `MailboxSettings.ReadWrite`. Draft editing, trashing, untrashing, deleting, categorizing messages, and (from Claude Desktop 19.39161.0) marking them read or unread would take `Mail.ReadWrite`.

**The SharePoint scope is the wrong one.** `Sites.ReadWrite.All` creates, updates, and deletes list items. File and folder work in OneDrive and SharePoint, including renaming, moving, copying, and making sharing links, calls for `Files.ReadWrite.All`. Adding `Sites.Read.All` beside it allows publishing an HTML page on a site and changing it later.

**The OneNote scope is too narrow.** `Notes.ReadWrite` reaches the user's own notebooks. Pages in notebooks of a team, a SharePoint site, or another user need `Notes.ReadWrite.All`. OneNote scopes need admin consent first and Claude Desktop 19.9903.0 or later.

**General rule.** Each write tool appears only if its scope is listed, and each listed scope must be consented on the app registration. Dropping all write scopes makes the connector read-only again, though consent already given stays until it is removed in the Microsoft Entra admin center.